**Anatomy of a "high-level guide with references" `SKILL.md`**

The high-level guide with references layout gives an Agent Skill's main file, `SKILL.md`, three parts: YAML frontmatter, a brief quick start, and links to detail files. It is one form of progressive disclosure, in which Claude loads extra material only when needed.

````markdown
---
name: pdf-processing
description: Extracts text and tables from PDF files, fills forms, and merges documents. Use when working with PDF files or when the user mentions PDFs, forms, or document extraction.
---

# PDF Processing

## Quick start

Extract text with pdfplumber:
```python
import pdfplumber
with pdfplumber.open("file.pdf") as pdf:
    text = pdf.pages[0].extract_text()
```

## Advanced features

**Form filling**: See [FORMS.md](FORMS.md) for complete guide
````

`FORMS.md` stays unread until a task needs it.